Applying deadline rules in the `docket-watcher` template, from Anthropic's anthropics/claude-for-legal repository, happens in a tier that works from structured JSON and never from the court filings themselves. The rules are the ones the deploying team has configured, and the component applying them has neither MCP nor web access. For the tier as a whole, the README lists four tools (`Read`, `Grep`, `Glob`, `Agent`) and a read-only gdrive connector for jurisdiction config. The component is `deadline-mapper`, and the tier is labeled `deadline-mapper` / Orchestrator.